The project structure in Anthropic's mcp-builder Node/TypeScript guide, which covers v1 of the MCP (Model Context Protocol) TypeScript SDK, places three files at the root of the server's folder: `package.json`, `tsconfig.json` and `README.md`. Source code goes in `src/`. Built JavaScript files go in `dist/`, where the entry point is `dist/index.js`. At the top level the layout looks like this:

```
{service}-mcp-server/
├── package.json
├── tsconfig.json
├── README.md
├── src/
└── dist/
```